# Code review: sandbox options for a TypeScript Agent SDK build agent

The pull request passes these options to `query()` for a session whose working directory is `/srv/app`:

```typescript
options: {
  sandbox: {
    enabled: true,
    allowUnsandboxedCommands: true,
    filesystem: {
      denyWrite: ["release.json"],
      denyRead: ["/srv/archive"]
    }
  },
  permissionMode: "bypassPermissions"
}
```

**Blocking: permission mode.** `allowUnsandboxedCommands` lets the model ask to run commands outside the sandbox. Paired with `bypassPermissions`, it lets the model execute such commands autonomously and without approval prompts, apart from the actions that no permission mode auto-approves. The model can effectively escape sandbox isolation silently. Switch to `"default"` and add a `canUseTool` handler that allows or denies these requests:

```typescript
permissionMode: "default",
canUseTool: async (tool, input) => {
  if (tool === "Bash" && input.dangerouslyDisableSandbox) {
    if (isCommandAuthorized(input.command)) {
      return { behavior: "allow" as const, updatedInput: input };
    }
    return {
      behavior: "deny" as const,
      message: "Command not authorized for unsandboxed execution"
    };
  }
  return { behavior: "allow" as const, updatedInput: input };
}
```

The model marks such a request with `dangerouslyDisableSandbox: true` in the tool input, and `isCommandAuthorized` is a function that we write ourselves. The handler covers only the requests it receives. Some skip it, such as commands that an allow rule has approved.

**Blocking: `denyWrite` entry.** This list holds file path patterns that are denied write access, and it defaults to `[]`. Since `release.json` is in the session's working directory, blocking sandboxed writes to it requires the absolute path, `"/srv/app/release.json"`.

**Approved: `denyRead` entry.** This list holds the file path patterns denied read access in sandbox mode. Its default is also `[]`, so listing `/srv/archive` explicitly is the right way to close that directory.